Particulates or discoloration are grounds for rejecting a prepared product at visual inspection, and a protocol should say so alongside the required label elements, the preparation area (a biological safety cabinet or sterile compounding area), and special handling including personal protective equipment. If the product is reconstituted, the text gives diluent, volume, mixing, final concentration and stability; if diluted, final volume, incompatibilities and compatible diluents like 0.9% NaCl or D5W. This is the preparation content of Section 6.3 in the clinical-trial-protocol skill, anthropics/healthcare repository, by Anthropic.